While adding automatic history summarizing to a recipe-planning chatbot on the Claude Messages API, a developer finds two similar-looking strings in a colleague's notes and is about to paste the same one into both the header and the request body.

The feature is threshold compaction, a beta capability on select models such as Claude Sonnet 5.5, in which the API summarizes older context once input tokens reach a trigger. It uses two separate identifiers:

| Purpose | Value | Location |
| --- | --- | --- |
| Required beta header | `compact-2026-01-12` | Request header |
| Edit type | `compact_20260112` | `context_management.edits` |

Hyphens separate every part of the header's name, date included, whereas the edit type has one underscore followed by an unbroken date. The chatbot needs both: the Messages API requires the header for this feature, and the edit opts the request in.